**Creating a first user profile for a Bedrock application**

Two choices come up when creating a user profile to attribute an end customer's Claude requests on Amazon Bedrock. The first is location: use an organization on the Claude API, or use Claude Platform on AWS as the alternative. The second is the profile's access type, and Bedrock doesn't narrow that choice. Nor does Claude Models on Google Cloud (Google managed). Both platforms accept either value, `passthrough` or `application`.